**Giving a refused sender access in a Grid with one Claude organization**

Say your Slack Enterprise Grid has workspaces paired only to your Claude organization, and someone is refused when they mention Claude in a channel shared across workspaces. Either bring that person into a workspace already paired with your organization, or pair their own workspace with it. Both options resolve the Claude Tag notice "Claude can't work with you in this conversation" as long as no other Claude organization is paired in the Grid; if one is, the fix differs. Have the person mention Claude again to confirm the notice is gone.